**`/status` and the `Organization` row**

`/status` is a command entered at the Claude Code prompt. Its output includes an `Organization` row, which names the claude.ai organization that Claude Code is signed in to.

```text
/status
```

The row helps when troubleshooting Claude Code's Chrome integration, since a user with more than one claude.ai organization must sign the Claude in Chrome extension in to the organization shown there.